**Kickoff agenda: hill-climbing the support assistant**

Purpose: agree on the plan for improving our Claude-powered assistant through repeated edits scored on a fixed eval, using `/claude-api hillclimb`.

**Item 1. Goal (decide first).** The loop behaves differently for each goal, so this precedes any talk of prompts, tools or models. Our candidates come from the metrics and perf fields that the eval records today. Choose one:

- Raise the headline metric. This is recommended when an eval is new and the score has obvious room.
- Cut cost per request, with the headline metric held within noise of baseline.
- Cut latency under the same hold.
- Move to another model and recover the headline metric on it.

**Item 2. Write the decision down.** The goal goes into `_state.json`, the loop's state file. Otherwise a session that resumes later can quietly return to climbing the score. If we pick cost and hold accuracy, the entry reads:

```json
"approve_each_round": false,
"goal": {"target": "cost_usd", "direction": "lower", "hold": ["accuracy"]}
```

**Item 3. Scope.** With the goal fixed, decide which part of the app may change.

**Item 4. Subagent wiring.** The assistant spawns subagents. Before the loop starts, someone confirms that the model, effort and prompt we iterate on arrive at every one of them, and that traces record the subagents' turns. A setting that silently stops at the parent agent would make each round spent on it a no-op.

Outputs: chosen goal, saved state entry, agreed scope, and a named owner for item 4.